`platformOverrides` entries in an organization's `sessionStatusLine` setting carry over to groups in the Admin Console for Claude Desktop on 3P. These entries give a status line program per operating system (`win32`, `darwin` or `linux`). A group that sets only `command` keeps the organization's programs, and devices on those systems run them, not the group's. To change one, also set that system's `command` in the group.